Instruction scope is read narrowly by Claude Sonnet 5, particularly at lower effort levels. An instruction given for one item is not silently generalized to another, and a request that was never made is not inferred. When a rule is meant to apply broadly, the prompt has to state its reach, for example:

```text
Apply this formatting to every section, not just the first one
```